**`products[]` in the Claude Enterprise cost report**

`products[]` selects the product surfaces included in `GET /v1/organizations/analytics/cost_report`, the Claude API's legacy cost report for Claude Enterprise organizations (scope `read:analytics`). Without it, all products are included. The accepted values are `chat`, `chat_cowork_unified`, `claude-tag`, `claude_code`, `claude_design`, `claude_in_chrome`, `claude_meetings`, `cowork`, `office_agent` and `science`. Note that `claude-tag` is written with a hyphen. Adding `group_by[]=product` breaks out a value per product.

```
GET /v1/organizations/analytics/cost_report?starting_at=2026-03-01T00:00:00Z&products[]=claude-tag
```